**ZDR on `/v1/messages` with structured outputs**

Zero data retention (ZDR) eligibility for Claude structured outputs on `/v1/messages` is qualified, and restrictions apply to Covered Models. Only the JSON schema is cached, for optimization, for up to 24 hours since it was last used. Prompts and responses aren't retained beyond the API response, unless a model's own data retention requirements apply or retention is needed to comply with law or combat misuse.